Blocking of hosts that are not allowed depends on one line in the network allow list of anthropics/claude-agent-sdk-typescript. The repository's CLAUDE.md describes that line as "what makes the firewall block the rest" and instructs coding agents to leave it in place when working on GitHub Actions workflows. The file is `.github/egress-firewall.yaml`, and the line reads:

```yaml
mode: enforce
```